`ToolResultBlock` is the Python Agent SDK content block that holds a tool execution result. The dataclass has one required field, the string `tool_use_id`, and two optional fields that default to `None`. `content` can be a string, a list of dictionaries, or `None`, and `is_error` can be a boolean or `None`.

```python
@dataclass
class ToolResultBlock:
    tool_use_id: str
    content: str | list[dict[str, Any]] | None = None
    is_error: bool | None = None
```